Mateo, a sound editor, set up a helper in Claude Desktop that searches an audio library on his studio's network. It works there, but it is missing when he opens claude.ai in a browser.

His helper is a local MCP (Model Context Protocol) server, configured in Claude Desktop through `claude_desktop_config.json`. Local servers are a separate mechanism from custom connectors. They use the local network, whereas custom connectors reach remote MCP servers from Anthropic's cloud. Local MCP servers aren't available in claude.ai, and they aren't available in Cowork sessions that run in the cloud either. Mateo can use his audio search in Claude Desktop, or in a Cowork session running locally on his device.